A reporter at a technology trade publication is writing up several cyber defense moves that Anthropic announced on one day, and her editor asks what ties them together.

The announcement, dated August 21, 2026, covered four initiatives. Anthropic was working with partners to integrate Claude Mythos 5 into their security tools. Claude Security, which scans codebases for vulnerabilities and suggests patches, began running scans on Claude Mythos 5. The new Defender Advantage Fund (0xDAF) was to provide $35 million in credits for open-source security. The Cyber Verification Program for vetted defenders was to expand.

Anthropic described these initiatives as a continuation of its efforts toward two aims: making the defensive capabilities of frontier models available to more people and organizations, and supporting the open-source community in hardening their projects against attack. The reporter attributes that framing to Anthropic in her draft.